**Getting started with the Anthropic Ruby SDK**

Ruby programs reach the Claude API through the `anthropic` gem. Install it once from the shell:

```bash
gem install anthropic
```

Then load the library with `require "anthropic"` and build a client. Calling `Anthropic::Client.new` without arguments makes the client look for credentials in its environment. It can use the `ANTHROPIC_API_KEY` variable, the `ANTHROPIC_AUTH_TOKEN` variable, or a profile created by signing in with the `ant` command-line tool (`ant auth login`). For local development this is the form to prefer, since no key is written into the program. The constructor also accepts `api_key: "your-api-key"`, which is meant only for cases where one specific key has to be injected.

A first request needs a model, an output limit and a list of messages:

```ruby
require "anthropic"

client = Anthropic::Client.new

message = client.messages.create(
  model: :"claude-opus-5-6",
  max_tokens: 16000,
  messages: [
    { role: "user", content: "What is the capital of France?" }
  ]
)
```

The model ID, here for Claude Opus 5.6, is written as a Symbol with quoted syntax, and each message is an ordinary Ruby hash holding `role` and `content`.

Before planning a larger project, it helps to know how far Ruby support extends. The Claude API itself is supported, and a tool runner is offered in beta as `client.beta.messages.tool_runner()`. The Agent SDK has no Ruby version yet.